# Design Note: The Screenshot Feedback Loop in Computer Use

**Subject.** Computer Use is the agent in which Claude operates an interface through tool calls. This note looks at how it tests a web application, as presented in the Claude Academy course "Claude with Amazon Bedrock", and at what that design offers anyone building an agent.

**Mechanism.** Claude issues tool calls with actions such as `screenshot`, `left_click` and `type`. Each of those calls returns a screenshot, so a click or a typed entry is followed at once by a picture of the interface as it now stands. With that visual feedback Claude can understand what is happening and adjust what it does next.

**Underlying pattern.** The design is an instance of "observe first, then act": gather information about the environment through tools, and only then change something. Claude Code, the coding agent, behaves the same way when it reads existing files before updating one.

**Termination.** A feedback loop needs exits. An effective Claude agent goes on executing its tools until it meets its success criteria, runs into an error, or arrives at an iteration limit. Because the work is spread over repeated steps, the agent has opportunities to correct its course and refine the result along the way.

**Risk.** Errors in Computer Use cost very little. Claude Code sits slightly higher on the same scale, with an error cost that is low but not negligible. When borrowing this loop for a new agent, estimate the cost of a mistake in your own setting and compare it with these two.